Rafael, a QA engineer, has been asked to sign off on a teammate's Claude Code slash command before it goes out to the public. He needs headings for his review so that it isn't a matter of taste.

He can borrow them from `marketplace-considerations.md`, a reference in the command-development skill of the plugin-dev plugin (GitHub repository anthropics/claude-plugins-official). Its best practices summary names five Quality Standards for distributed slash commands: Complete, Tested, Secure, Performant and Ethical.

Each heading gives Rafael something to examine. Complete covers documentation and working features. Tested covers real environments and edge cases. Secure means no vulnerabilities and safe operations. Performant means reasonable speed and efficient use of resources, and Ethical means respecting privacy and user consent.